# How to migrate a codebase to a newer Claude model with /claude-api migrate

The `claude-api` skill, bundled with Claude Code, has a `migrate` subcommand that updates code for a newer Claude model.

**1. State the target and the scope.** For a whole project, run:

```text
/claude-api migrate this project to the latest Claude Opus model
```

A partial migration names its scope in the prompt, either a directory or particular files:

```text
/claude-api migrate everything under src/ to the latest Claude Opus model
/claude-api migrate apps/api.py and apps/worker.py to the latest Claude Opus model
```

**2. Answer the scope question if it appears.** A prompt that gives only the target model leaves the scope unclear. The skill then asks before it edits, and you pick the entire working directory, a subdirectory, or a list of files. Messages API code and Claude Managed Agents (beta) code get the same question.

**3. Let the skill classify the files.** Ahead of any edit, each file is sorted as a caller, a model definer, or an opaque string reference. Model IDs are then swapped across all supported languages, and typed SDK constants are included: `Model.CLAUDE_OPUS_4_8` becomes `Model.CLAUDE_OPUS_5_5`, for example.

**4. Read the explanations.** During the edits, the skill says what it is changing and gives the reason.

**5. Work through the closing checklist.** The run ends with a list of items for you to verify yourself. It typically names integration tests, prompts that control length, and new baselines for cost and rate limits.